A project that uses DynamoDB single-table design should have a PK/SK (partition key and sort key) pattern defined for every entity, such as `PK=PROJECT#id, SK=ISSUE#id`. That tip accompanies a broader request in Anthropic's archived re:Invent 2025 coding agent demo: a build plan should give access patterns, plus table name, keys and GSIs for DynamoDB, or tables, columns, relationships and indexes for SQL. The guidance belongs to the `database_design` element of `BUILD_PLAN_TEMPLATE.md` in riv2025-long-horizon-coding-agent-demo.